"No errors, so we're done," writes the engineer behind a parking-garage help bot. A garage operator supplied its own bucket and encryption key, and every one of its requests to Claude succeeds. The bot's configuration, however, still points at the general workspace that all customers share.

Success says nothing about which storage was used. Under Enterprise Frontier Safeguards (EFS) on Claude Platform, a workspace that isn't linked to the customer also accepts that customer's requests. It then applies its own key, bucket, and retention settings to the data, and the operator's bucket and key aren't the ones in use.

The fix has two parts. The engineer sends the operator's requests through the workspace linked to the operator, and includes the operator's user profile ID on every request. To confirm the setup before real traffic moves over, the engineer sends test requests that way and the operator checks its bucket for new objects.